The Set Up Slack Channel endpoint of the beta Claude Tag API works in two steps: setting the Slack channel up, and applying `settings`. When the second step is refused, the response is the refusal. The channel stays set up with every setting unset, and the error's `details.slack_channel_id` holds the channel's identifier.

```
POST /v1/organizations/claude_tag/slack_channels
```